`platform.claude.com/data-controls/compliance` is the Claude Console page that holds the **Compliance API** toggle for an organization on Claude Models on Google Cloud (Anthropic managed). While the toggle is off, the Compliance API records no activity events, and turning it on afterward doesn't bring those events back. The Activity Feed is available through the API.